Moving from a plain question to tool use or prompt caching changes only the JSON body in Anthropic's cURL examples for the Claude API. Tool use adds a `tools` array and prompt caching adds a `cache_control` marker, while the destination and headers carry over from a basic message request. Each is a POST to `https://api.anthropic.com/v1/messages` that declares a JSON body, passes the API key and states the API version:

```
Content-Type: application/json
x-api-key: $ANTHROPIC_API_KEY
anthropic-version: 2026-10-21
```